A rejected region or bucket name, a rejected AWS account ID (Amazon S3), or a rejected project number (Google Cloud Storage) produces a 400 when you activate a customer-owned bucket as External Storage through the Admin API, and the `message` explains the next step. A check Anthropic was unable to run produces a 503, on activate for both clouds and also on attach for Amazon S3. Wait a few minutes before trying again, and report repeats to your Anthropic account team. In this Enterprise Frontier Safeguards (beta) flow, both errors lack `error.details.error_code`.